**Counted and uncounted text that the API adds for slow calls**

Two kinds of API-written text can accompany slow tool calls on the Claude Messages API, and they are accounted for differently. Text added to running and late results counts toward input tokens. A short system prompt paragraph doesn't count toward them, although it occupies part of the context window. That paragraph isn't always present: the API might add it when the request's `tools` include the wait tool for async tools.